**Pay stubs in UKG Anywhere for Claude: latest one only, or history too?**

History too. The UKG Anywhere plugin includes `employee-pay-statement-skill`, which shows the signed-in employee's pay statements in UKG. You can ask for the latest statement or the last N statements, such as the last three. It can also show pay for a month, a quarter, a year or a date range, along with totals. Beyond displaying the figures, the skill explains earnings, deductions, taxes and taxable wages. The statements it shows belong to the employee who is signed in.